A furniture manufacturer's IT lead ran a pre-check on a new plugin repository, saw no errors, and announced that all the plugins would be available. After the repository was connected, one of them never reached members.

The pre-check was marketplace validation in the Plugins API for Claude Enterprise organizations, run through `validate_repository` or `validate_archive`. Validation performs only the content checks that a synchronization begins with, and it runs no content scan. A plugin absent from `plugin_errors` can therefore still fail or be skipped once the marketplace really synchronizes. One example is a plugin containing files that the scan cannot check, for which the report shows no error.

A `valid: true` result means that `marketplace.json` is well-formed and `plugin_errors` is empty. The IT lead should confirm each plugin's availability after the synchronization before announcing it.